**Can I put `acme/*` in a Claude Tag Bundle's read-only repo list?**

You can't. The read-only list, `read_only_repositories`, takes a single entry form: `owner/repo`, which names one repository on github.com, with `owner` being a GitHub organization. That form is valid in the write access list, `repositories`, too. The other three forms, `owner/*`, `host/owner/repo`, and `host/owner/*`, are accepted only in the write access list. For read-only access across `acme`, list each repository by name, such as `acme/api`. It also follows that repositories on a GitHub Enterprise host can be named only in the write access list. This is the Claude Tag API beta, for Claude Enterprise organizations.